Two brothers run a bike repair shop and ask Claude for marketing help in different ways. One has a finished plan for a tune-up sale and wants it carried out. The other just feels the shop is too quiet online. Anthropic's small-business plugin sends them to different skills.

The first brother needs canva-creator, the plugin's one-shot campaign executor: a finished brief goes in and a complete campaign comes out. It is meant for an owner who hands off or points at an approved brief, with phrases such as "run this brief," "execute the campaign," "turn this brief into posts," or "build the campaign from the plan we approved."

The second brother has no brief. Requests like "I need to post more" or "what should we post" belong to social-content-engine instead, because that skill owns the standing calendar for day-to-day posting.